To judge whether a task suits a Claude Cowork pilot, a team can check it against four descriptions. Data pulls and meeting prep docs are high-volume and repetitive. Quarterly financial reports, regulatory monitoring and pipeline reviews are information-dense synthesis, with a person bridging systems. Legal reviews of marketing blogs or creative briefs create cross-functional bottlenecks, so faster turnaround frees everyone downstream. Some work depends on expertise yet follows a process. Good candidates fall into one or a few of these categories, according to Anthropic's guide "Deploying Claude across your organization."